# Worked Example: Moving from Claude Sonnet 4.6 to Claude Sonnet 5.6

A support application on the Claude API uses 100 million uncached input tokens and 20 million output tokens a month on Claude Sonnet 4.6. The team wants a forecast for Claude Sonnet 5.6. Rates below are USD per million tokens (MTok).

**Current bill.** Claude Sonnet 4.6 is priced like Sonnet 4.5 and Sonnet 4: $3 base input, $3.75 for 5-minute prompt cache writes, $6 for 1-hour writes, $0.30 for cache hits and $15 output. The month costs 100 × $3 + 20 × $15 = $600.

**First estimate.** Claude Sonnet 5.6, Sonnet 5.5 and Sonnet 5 charge $2 base input, $2.50 for 5-minute writes, $4 for 1-hour writes and $10 output. With unchanged token counts, the bill is $200 + $200 = $400.

**Tokenizer correction.** The counts will change. Claude Sonnet 4.6 and earlier models use the previous tokenizer, while Claude 4.7 and later models and Claude Mythos Preview use a newer one. It contributes to their improved performance and yields approximately 30% more tokens for identical text. Assuming the same amount of text, the counts become about 130 million and 26 million, for $260 + $260 = $520. The true increase varies with content and workload shape.

**If the team picks Claude Sonnet 5 instead.** The rates used above are the same. Its $2/$10 price, announced as introductory through August 31, 2026, is now standard, and the rise to $3/$15 planned for September 1, 2026 will not happen. Cache hits are the one difference: $0.20 on Sonnet 5 against $0.10 on Sonnet 5.6 and Sonnet 5.5.